After an acquisition, a fleet-maintenance software company finds itself with engineers on three clouds: the original team on AWS, the acquired team on Google Cloud, and a mobile group buying through Microsoft. Their repair-log summarizer was tuned on Claude Opus 5.5, and nobody wants to retune it per team.

They don't have to switch models, because Claude Opus 5.5, an active legacy model, is offered on seven platforms:

1. Claude API
2. Amazon Bedrock
3. Amazon Bedrock (bedrock-runtime)
4. Claude Platform on AWS
5. Claude Models on Google Cloud (Google managed)
6. Claude Models on Google Cloud (Anthropic managed)
7. Microsoft Foundry

The AWS team has three entries to choose from, the Google Cloud team has a Google managed and an Anthropic managed option, and the mobile group has Microsoft Foundry.